**Q: I hit Test connection on a new SSH host in Claude Desktop and got pop-ups. Can I just click through them?**

Read them first, because two are trust decisions. While Claude Desktop connects after you select **Test connection**, it can show these dialogs:

* `Connect to SSH host?`: select **Connect** only if you trust that host.
* `Connect to <host> for the first time?`: check the host key, which proves which machine you're connecting to, before you select **Trust and connect**. If its fingerprint differs from the machine's own, or you can't check it, don't connect.
* A login prompt, shown when `ssh` needs one: enter the password, key passphrase, or one-time code.

The caution matters because someone who has taken over the remote machine can act as you in Claude.